**Matching an aspirate to its dispense**

Probe number decides which aspirate operation goes with which dispense operation when liquid handler data is converted to the Allotrope Simple Model (ASM). Each matched pair yields one measurement. The place where liquid was aspirated is written in `source_*` fields, and the place where it was dispensed in `destination_*` fields. Both volumes, `aspiration volume` and `transfer volume`, must appear in the record. These steps make up the pairing logic in the Bio-Research plugin's instrument-data-to-allotrope field classification guide.